**Code review: the read loop of an MCP stdio client**

The change under review is pseudocode for a Model Context Protocol (MCP) client that uses the stdio transport under specification version 2026-07-28.

```
for each line on the server's stdout:
    treat it as the response to the most recent request
    write an acknowledging JSON-RPC response to the server's stdin

for each line on the server's stderr:
    mark the server as failed
```

**Comment 1: not every line is a response.** All server messages share `stdout`, and there are no per-request streams. Three kinds arrive: responses, notifications tied to an in-flight request (`notifications/progress` and `notifications/message` are examples), and notifications delivered for an active `subscriptions/listen` request. Responses are correlated by JSON-RPC `id`, so matching on the most recent request is wrong.

**Comment 2: subscriptions have no routing.** The client MUST correlate subscription notifications using the `io.modelcontextprotocol/subscriptionId` field in `_meta`.

**Comment 3: remove the acknowledgment.** A client MUST NOT write JSON-RPC responses. Only requests and notifications go to the server's `stdin`, one message per line.

**Comment 4: `stderr` is a log.** The server MAY write informational, debug, and error text there as UTF-8 strings, and the client SHOULD NOT assume that it signals an error. Capturing, forwarding, and ignoring it are all permitted.

Suggested revision:

```
for each line on the server's stdout:
    response                  -> match by id
    subscription notification -> match by io.modelcontextprotocol/subscriptionId in _meta
    other notification        -> handle for its in-flight request

for each line on the server's stderr:
    forward it to the log
```